The lastminute.com integration for Claude, as its Claude marketplace listing describes it, supplies real-time flight and hotel data for travel planning. The listing names three benefits for users: instant price comparisons, flexible filters and intelligent recommendations. It also describes its search for flights, hotels and dynamic packages (flight + hotel) as powered by lastminute.com.